Skills and tool descriptions tend to show the same stale patterns as prompts written for an older Claude model. Those patterns include over-specific instructions such as "verify twice," mandatory step-by-step procedures, and contradictory rules. A developer who audits an application's prompts against the current model should extend the review to both of these places.